**Can I list a profile's action URLs?**

*I found `action_urls()` under user profiles in the Anthropic Rust SDK and figured it would have list and retrieve like the other clients.*

It has neither. The beta client `client.beta().user_profiles().action_urls()` has exactly one method, `create(ActionUrlCreateParams)`, so creating an action URL is the only thing you can do through it. The request is:

```
POST /v1/user_profiles/{user_profile_id}/action_urls
```

The path ties the action URL to a specific user profile through `user_profile_id`. Awaiting the call returns a `BetaUserProfileActionUrl`.